Once it is running, Anthropic's `browser-use-demo` quickstart (the Browser Automation Demo with Claude in `claude-quickstarts`) offers three interfaces on the local machine. The main UI is a Streamlit interface at http://localhost:8080. A NoVNC view at http://localhost:6080 lets a person see the browser. Any VNC client can also be connected to localhost:5900.